"I only want to watch the Claude calls go by in my terminal," says a teacher who is writing a small Java program that drafts feedback on student essays. She has no monitoring server and no wish to run one for a weekend project.

OpenTelemetry tracing in the Anthropic Java SDK covers this case. A span is the record of one traced operation, and a tracer provider decides where spans go. A provider that prints every span to the console takes one span processor wrapped around a logging exporter:

```java
var tracerProvider = SdkTracerProvider.builder()
    .addSpanProcessor(SimpleSpanProcessor.create(LoggingSpanExporter.create()))
    .build();
OpenTelemetrySdk.builder()
    .setTracerProvider(tracerProvider)
    .setPropagators(ContextPropagators.create(W3CTraceContextPropagator.getInstance()))
    .buildAndRegisterGlobal();
```

Here `LoggingSpanExporter` is the exporter and `SimpleSpanProcessor` is the processor added to the builder. She registers the provider before the first Claude call she wants traced, and she calls `tracerProvider.close()` after the calls are done.